**Q: One of our agent sessions cost more than I expected, and I'd like to see which tools it leaned on. Do I have to dig through event logs by hand?**

Open the session in the Claude Console first. Its session viewer was redesigned on August 19, 2026, and the new Inspector panel covers what you're after: session details and cost, plus per-tool statistics.

The Inspector also showed the session's raw events, its mounted resources, and per-thread activity. Outside that panel, the redesign added a timeline minimap and grouped the transcript by model request, so you can follow the session one request at a time.